An online bookstore has decided to run its recommendation feature with US-only inference. Its developer opens the workspace on Claude Models on Google Cloud (Anthropic managed), looks for a geography setting to change once for all traffic, and finds that it can't be edited.

That is expected: the workspace's geo settings are read-only on this platform. Data residency is controlled by the `inference_geo` parameter, which defaults to `"global"`. US-only inference means setting `"us"` on each request:

```json
"inference_geo": "us"
```

A request that omits the field gets the `"global"` default, so the bookstore adds it in the shared function that builds its requests rather than at scattered call sites. The cost estimate changes as well, because `"us"` is billed at 1.1x the price.